An engineer at a small startup opens his draft notebook with "We will build a research agent using the Claude SDK...", follows it with a list of SDK methods, and sets one goal: "Learn about agents". A teammate says the opening does not tell readers why they should care.

His draft hits all three introduction anti-patterns named by the cookbook-audit skill, the rubric for reviewing notebooks in Anthropic's claude-cookbooks repository. The first is leading with machinery, and his first sentence is the skill's own example. The second is the feature dump, a listing of SDK methods or tool capabilities. The third is vague learning objectives, such as "Learn about agents" or "Understand the API". The skill prefers problem-first framing, such as "Your team spends hours triaging CI failures...", with specific, actionable learning objectives that use action verbs like Build, Implement or Deploy.